Lena, a paralegal, wants to see every page Claude is about to open before it does so, even though her firm's setup allows browsing freely. In Claude Desktop on third-party (3P), each user can make Web Search or Web Fetch stricter than the administrator's configuration, but never looser. She goes to **Plugins > Your plugins > Show all** and sets **Web fetch** under **Built-in tools**. The message box's **+** menu, then **Plugins**, then **Connectors**, leads to the same setting.

Each tool takes one of three values, covering her sessions in the Claude and Code tabs:

* **Default**: the configuration and the session's permission mode decide whether Claude asks first.
* **Always ask**: Claude asks before each call, including in Auto mode.
* **Blocked**: Claude can't use the tool.

Lena picks **Always ask**.